For material contracts, the diligence-issue-extraction skill in Anthropic's corporate-legal plugin (claude-for-legal repository) has a standard extraction set of six checks. They are change-of-control provisions (triggered by this deal, and is consent required), assignment restrictions (can the contract move to the buyer), exclusivity or non-compete clauses that restrict the buyer's business, most-favored-nation (MFN) pricing constraints, termination rights that let the counterparty walk because of the deal, and unusual indemnities or liability exposure.